Calling a plugin marketplace `org`, `org-provisioned`, or `unknown` gets it rejected by the managed marketplace sync in Claude Desktop, whatever mix of uppercase and lowercase the name uses. Renaming the marketplace is the fix. Claude Code points out the conflict when the owner runs `claude plugin validate`, which issues the warning `Marketplace name "<name>" is reserved in Claude Desktop`.